Moving chats, Cowork tasks, and Code sessions from one Claude Desktop install to another as a zip became possible for third-party (3P) deployments on 2026-08-17, in v1.32352.0. Users started the export at Settings > Import & export, and it covered the data on that computer. The capability was off by default and needed two settings at `true`: `claudeAiImport.enabled` and the newly added `claudeAiImport.exportEnabled`.